**Does Anthropic's plugin-dev toolkit have one full script showing how a Claude Code plugin should read its settings file? I keep finding fragments and want to see them put together.**

Yes. The plugin-dev toolkit, in the GitHub repository anthropics/claude-plugins-official, includes a plugin-settings skill. Its reference file `parsing-techniques.md` closes with a "Complete Example": a single bash script that reads a `.claude/plugin-name.local.md` settings file, which is a markdown file with YAML frontmatter between `---` markers. The file's path is `plugins/plugin-dev/skills/plugin-settings/references/parsing-techniques.md`. The earlier parts of that reference cover individual techniques, such as extracting fields and validating them. According to the reference, the final script "provides robust settings handling with defaults, validation, and error recovery."